Hooks in Claude Code server-managed settings (Claude for Teams and Claude for Enterprise) use the same format as hooks in `settings.json`. This `PostToolUse` hook runs an audit script after `Edit` and `Write` tool calls across the organization:

```json
{
  "hooks": {
    "PostToolUse": [
      {
        "matcher": "Edit|Write",
        "hooks": [
          { "type": "command", "command": "/usr/local/bin/audit-edit.sh" }
        ]
      }
    ]
  }
}
```

Hooks execute shell commands, so users approve them first when Claude Code asks for approval.